An open-source maintainer often sees Claude Code ask permission for several shell steps chained into one line. He wants to approve such steps for the future, but a standing approval built from the entire line as a single unit is a poor fit for what he means to allow.

Claude Code 2.1.59 improved the "always allow" prefix suggestions for compound bash commands. A compound command joins several subcommands, as in this example:

```bash
cd /tmp && git fetch && git push
```

Earlier suggestions treated the whole command as one. From version 2.1.59, Claude Code computes smarter per-subcommand prefixes instead. In the example above, the subcommands are `cd /tmp`, `git fetch` and `git push`, and the suggested prefixes are worked out per subcommand rather than for the full line.